A freelance developer is sketching how to filter an agent's stored memories by folder. His first idea is to name each folder after a client's email address and filter on that name from Terraform.

The documentation of the `anthropic_beta_bedrock_memories` data source, part of the Anthropic Terraform provider, warns against this. The `path_prefix` argument, which limits the listing to memories whose path starts with a given prefix, appears in request URLs. For that reason it should not include secrets or personally identifiable information. An email address or an access token placed in the prefix would be carried in the URL of the request.

He switches to a neutral prefix that names the kind of content:

```hcl
data "anthropic_beta_bedrock_memories" "notes" {
  memory_store_id = "memstore_..."
  path_prefix     = "/notes/"
}
```